**Q: Offboarding question: once an employee's account is deleted, can we still tell that they were the one who attested in Security posture?**

The attestation's fields won't tell you, but the Activity Feed might. When the account of the person who attested on the Security posture page in claude.ai is deleted, Anthropic keeps the attestation's fields without that person's account. The comment, meaning the written answer saved with the attestation, is kept as well.

The Activity Feed can hold its own record of who attested, separate from the attestation. Deleting the account does not delete that record. It never includes the comment, so it covers who attested and not what they wrote.